Tomorrow an esports league will change the name that its login service gives for itself, so that Claude Enterprise can reach it through an MCP tunnel. The developer of the match-schedule MCP server wants to know what to fix tonight.

The change is part of split metadata, which sets the authorization server's `issuer` to its route's tunnel hostname. Up to two preparations apply. If the authorization server puts `issuer` in its tokens, the MCP server must accept both the old value and the new one. If the redirect after sign-in carries an `iss` value, as RFC 9207 defines, that value must exactly match the new `issuer`, or Claude refuses the sign-in. An authorization server that adds its own issuer to the redirect, as Keycloak does, is better served by **Tunnel OAuth configuration**, the connector setting that leaves the metadata alone.